**Q: I disabled a web tool in the Enterprise Admin Console and set it to Code only, but one developer's Claude Code still has it. Is the setting broken?**

Check that developer's Claude Code version first. The **Disabled built-in tools** field, on the **Capabilities** page under **Organization settings > Desktop 3P**, normally stops Claude from using the tools you list when it runs in Claude Code in the terminal.

There is one version-dependent gap. Claude Code 2.1.358 and earlier don't remove a web tool that you set to **Code only**. A developer on one of those versions still has the web tool despite your setting, so they need a version later than 2.1.358.